**ZDR and browser calls to the Claude API**

A zero data retention (ZDR) arrangement, meaning Legacy ZDR, prevents an organization from calling the Claude API directly from a browser. The API rejects cross-origin (CORS) requests from such organizations. A web application can still use Claude, provided that the Claude API requests are sent from the application's own back end.